Tools are what perform actions with side effects in an application built on the Claude API. Examples include sending an email, writing a file and updating a record. Claude can describe any of these in text, but a description carries nothing out. With tool use, Claude emits a structured request for the action, and code runs the operation that makes the change.